Fatima, a QA lead, has been handed a colleague's Claude Code plugin skill and asked to confirm that it works in practice. The files look tidy, but she wants to know what to observe when she actually uses it.

The final group in the validation checklist of plugin-dev's skill-development skill covers testing and has four items. The skill should trigger on the user queries it is expected to handle. Its content should be helpful for the tasks it is meant for. No information should be duplicated across files. And reference files should load when they are needed.

To try it, Fatima can load the plugin locally:

```bash
cc --plugin-dir /path/to/plugin
```

She then asks questions that should trigger the skill, judges whether the guidance helps, compares SKILL.md with references/ for repeated text, and watches whether the references come in when needed.